Grace teaches secondary-school history and uses Claude in her browser. She has been copying paragraphs from Anthropic's free learning site into the chat by hand so that Claude can explain them, and she would prefer that Claude read the pages directly.

The Claude Academy connector does that. In Claude on the web or desktop, setup has three steps:

1. Open Customize → Connectors and choose Discover.
2. Find Claude Academy and click Connect. It is ready at once, with nothing to sign in to.
3. In a chat, open the tools menu and confirm that Claude Academy is enabled.

If her school's account is on a Team or Enterprise plan, an organization owner or admin may need to enable the connector for the organization before these steps work for her.